A maintenance manager often talks about what an hour of stopped production costs. She is surprised that the Claude for Manufacturing plugin guards that figure as closely as the company's margins, while it treats the way scrap is costed more loosely.

The plugin's `shared/secret-config.md` marks four of its five commercial values as sensitive. Labor rate, burden (overhead) rate and margin rules are sensitive outright. Downtime cost per hour is sensitive as well, because it is derived from those three and inherits their handling.

Scrap costing basis is the exception. It is internal-only, but the plugin regards it as not confidential in the same way, so it is not marked sensitive. For her, the hourly downtime figure is handled exactly like the labor, burden and margin values that it comes from.